**What knobs do I get for changing how a Claude browser driver behaves, short of rewriting it?**

There are two in the browser toolset class, which is in beta in the Python and TypeScript SDKs. The `configs` constructor option switches individual members (browser actions such as `navigate` or `read_console`) on or off. An override of the `execute` method puts your code before and after each member call.

Use them with the interaction in mind. As soon as a class overrides `execute`, the SDK counts every member as implemented and offers Claude each one that's on by default. If your driver can't serve some of those, `configs` has to disable them before you run it.